How far a file transfer has come is expressed with three numbers in the Zoom Video SDK for Windows. The amount transferred is `unsigned long long transferredSize`, the total is `unsigned long long totalSize`, and the percentage is `float percentage`. The Zoom plugin's Windows API reference in anthropics/knowledge-work-plugins places all three in a struct whose name carries no `ZoomVideoSDK` prefix: `FileTransferProgress`. In this example, `progress` is a value of that struct.

```cpp
unsigned long long done = progress.transferredSize;
unsigned long long total = progress.totalSize;
float pct = progress.percentage;
```